**Worked example: which of two Claude models costs less to run 100 tickets?**

A support agent built on the Claude API must resolve 100 tickets. Two candidate Claude models are compared, called L and H here. All numbers are invented for the arithmetic and describe no real model.

| | Model L | Model H |
|---|---|---|
| Token cost per turn | 1 unit | 2 units |
| Turns per attempt | 10 | 6 |
| Cost per attempt | 10 units | 12 units |
| First attempts that fail and are retried | 40 | 5 |
| Tickets still failing after the retry | 10 | 0 |
| Downstream cost per unresolved ticket | 20 units | none |

Model L bills 140 attempts (1,400 units) plus 200 units downstream, and completes 90 tickets, which is about 17.8 units per completed task. Model H bills 105 attempts (1,260 units) and completes all 100, which is 12.6 units each.

H has twice the sticker price and is still cheaper. It finishes in fewer turns, while each failure by L is paid for up to three times: the failed tokens, the retry, and the damage downstream. For this reason Claude API spend is optimized per completed task and not per token, with quality read alongside cost in every judgment.

Two cautions apply when real figures replace these. First, per-model numbers change with each model release, so take them from Anthropic's current Pricing and Cost Optimization pages. Second, Anthropic's published measurements show only the direction and rough size of an effect. The failure rates and turn counts that decide this table must be validated on the project's own workload.

Model choice is also a tradeoff lever, along with budgets, effort and multi-model architectures. Each changes what the model can do, so this comparison belongs at the end of a cost pass.